**Why product cuts ignore credential provisioning**

Grouping Claude Enterprise connector analytics by `user_id` or `rbac_group_id` treats the provisioning of a managed credential as observed auth activity and credits it to the user who received that credential. Grouping or filtering by `product` leaves the same occurrence out, since it records who the credential was for but not which surface was involved. This occurrence is called a managed-token mint event, and it feeds the rules of `managed_auth_distinct_user_count` and `individual_auth_distinct_user_count` in the Claude API's `GET /v1/organizations/analytics/connectors` (scope `read:analytics`).

```
group_by[]=user_id    mint events count
group_by[]=product    mint events never count
```